**Client ID Metadata Document and Claude's OAuth client**

A Client ID Metadata Document is what Claude's own OAuth client uses for MCP connectors. An authorization server may support that client, or it may support dynamic client registration. If it supports neither, a Claude Enterprise organization supplies its own OAuth client for an MCP server reached through an MCP tunnel. Register the client with the authorization server, record the client ID, and set this callback URL:

```
https://claude.ai/api/mcp/auth_callback
```